**Q: What happens when I hit the Google button on the Claude login screen? Do I have to wait for a link in my Gmail?**

No, the emailed link belongs to the other login method, "Continue with email." Clicking "Continue with Google" opens a modal, which is a small window over the login screen. Enter your Google email address and your Google password there, then click "Next." Once you do that, you are authenticated into your Claude account. The password you type is the one for your Google account. The "Continue with Google" option appears when you open Claude on the web at claude.ai, in the desktop app, or in a mobile app.